**The MCP connector option in Claude's developer portal**

**MCP connector** is the submission type that an author picks to list a remote MCP server in Claude's Connectors Directory. A remote MCP server is an internet-hosted server that provides tools and data to Claude. The option lives in the developer portal at claude.ai/directory/manage: the author opens the portal, selects **Submit new**, and then chooses **MCP connector**. Submitting through the portal is open to anyone on a paid Claude plan. Plugins have a separate submission process.